**Q: I'm streaming from Claude with the beta message types in Java, and I need a `BetaMessage` at the end. I thought accumulation only existed for the regular `Message` class. Is that so?**

That's not the case. The Anthropic Java SDK offers two accumulators, which are helpers that record stream events and assemble them into a message object. `MessageAccumulator` produces a `Message`, and `BetaMessageAccumulator` produces a `BetaMessage`.

Usage is the same for both. Create the accumulator, hand it every event as you process the stream, and retrieve the assembled message when the stream is finished. With a synchronous stream, feed it from a `Stream.peek()` step in the pipeline. With an asynchronous stream, feed it inside the `subscribe()` call.